**Re-running `ant apply` after an edit**

`ant apply` is both the create and the update path for file-defined Managed Agents resources in the Anthropic CLI. Change the resource's file, then run the command again. For an agent the result is a new version, and any resource that references it is updated within that same run.

```sh
# after editing agents/summarizer.md
ant apply   # reconciles every file claude-lock.json already tracks
```

`claude-lock.json` is the lock file that maps each file to its resource ID.